**Serializers that write empty lists and extra fields**

Serialization code often writes out every field, filled or not. For browser events, that habit produces `invalid_request_error`. An empty list is refused:

```json
"state_changes": []
```

A `size_bytes` field on a `download_started` entry is refused as well, since that type declares only `download_id` and `url`, and so are two entries about the same download in one block. With the Claude API's browser use tool (`browser_toolset_20260801`), drop `state_changes` or the entire `browser_state` block when nothing happened.